A dynamic workflow in Claude Code, a JavaScript script that Claude writes and a runtime executes in the background, suits two situations. The first is a task that needs more agents than one conversation can coordinate. The second is a user who wants the orchestration codified as a script that can be read and rerun. Workflows come with all paid plans (Pro enables them in `/config`), Anthropic API access, Amazon Bedrock, Google Cloud's Agent Platform and Microsoft Foundry.